**`citations.enabled` on a `search_result` block**

The `citations.enabled` setting turns on attribution for a `search_result` block, the Claude API block that supplies your own text with a source and title. It is off by default. Once it is `true`, supported models such as `claude-opus-5-6` automatically add citations in Messages API responses when they use the block's information. The delivery route makes no difference: a tool result and top-level user content both work. A prompt that asks for only JSON might yield few or no citations. In Managed Agents, `agent.message` events don't include citations.

```json
{
  "type": "search_result",
  "source": "kb://article-1234",
  "title": "Troubleshooting Guide",
  "content": [{"type": "text", "text": "Check the configuration settings first."}],
  "citations": {"enabled": true}
}
```